A user who wants one conversation kept out of chat history and out of Claude's later searches of past chats can click the ghost icon, which appears in the upper right corner when a new chat is started outside of a project. Every plan offers this, from Free through Pro, Max, Ultra, Team, and Enterprise. Team and Enterprise members should know that such a conversation still appears in standard data exports and remains subject to their organization's data retention policies. The temporary conversation opened this way is called an incognito chat.